An observability engineer's collector sits behind a gateway that routes on `/otlp`. She has copied the full address for traces, ending in `/v1/traces`, and is unsure how much of it belongs in her Terraform file.

For the Anthropic Terraform provider's `anthropic_beta_telemetry_destination` resource, `endpoint_url` is a base URL. A path prefix such as `/otlp` is allowed, so she keeps that part. She drops the per-signal path `/v1/traces`, because the API appends it on delivery.

```terraform
resource "anthropic_beta_telemetry_destination" "traces" {
  endpoint_url = "https://gateway.example.com/otlp"
  workspaces   = { all = {} }
}
```

Some collectors accept traces on a different path. If hers did, she would also set `traces.endpoint_url`, in addition to the top-level `endpoint_url`.